`error.type` in a Claude API error gives the category, and one category can have several causes. Some errors, though not all, name the particular cause in `error.details.error_code`. The API reference lists the codes under `ErrorDetails`, and the set can grow. An error with no code, or with a code that the application does not recognize, should be handled by its `type` or HTTP status.

```json
"error": {
  "type": "rate_limit_error",
  "message": "You have reached your API usage limits: ...",
  "details": { "error_code": "enforced_spend_limit_reached" }
}
```